**Design note: a policy layer for Anthropic-hosted agentic browsers**

*Goal.* Our website needs to recognize requests from browsers that Anthropic hosts and that a Claude agent drives for a user, and then apply an allow or disallow setting that we choose. Anthropic gives site owners two identifiers for this: the `Claude-Agent` token in the User-Agent header and a published set of source IP addresses.

*Separate settings.* We keep one setting for Claude-Agent traffic and other settings for Anthropic's robots, meaning crawlers and fetchers such as ClaudeBot, Claude-User and Claude-SearchBot. Preferences for the robots are independent of the agentic browser choice, and the two can be managed separately. A single "Anthropic" switch would force one answer onto two distinct questions, so the design rejects it.

*Header match.* The rule tests whether the User-Agent contains `Claude-Agent`. It ignores the rest of the header, which can change.

*Address check.* A header match marks a request as a candidate only, because anyone can send that header. The request is accepted as genuine when its origin appears under Claude-Agent at https://claude.com/.well-known/sail. An automated job refreshes our rules from that file. This follows Anthropic's recommendation against hardcoding addresses that may change over time.

*Format risk.* The file's publication format, along with considerations for using it, is described in draft-kelley-webbotauth-sail-00. It has not become a standard yet and may evolve. We therefore place all parsing of the file in one small module, so that a format change requires an edit in one place and leaves the policy settings untouched.